**Q: Our internal wrapper always sends `anthropic-beta: ce-plugins-2026-09-01` when deleting plugins, and a teammate says calls fail without it. Is it mandatory?**

It isn't. The Plugins API's Delete Plugin endpoint, `DELETE /v1/organizations/plugins/{plugin_id}`, accepts the `anthropic-beta: ce-plugins-2026-09-01` header but does not require it. The condition is that a request without the beta header must send `anthropic-version`, for example:

```bash
-H 'anthropic-version: 2026-10-21'
```

Your wrapper can keep sending the beta header, or drop it and make sure that `anthropic-version` is present. If your teammate's failing calls carried neither header, they broke that rule. Either way, the endpoint is for Claude Enterprise organizations and needs an Admin API key with the `write:plugins` scope.